A QA engineer named Tomasz is writing a smoke test for a freshly launched agent container. His first draft sends the agent a real research question just to see whether anything answers, which costs an API call each time.

The hybrid Docker server in the Claude Cookbook's "Hosting your agent" notebook, which wraps a research agent built on the Python Claude Agent SDK, has an endpoint for this check. `GET /health` returns status 200 with a short JSON body once the docker-compose container has started:

```bash
cd hosting/docker && docker compose up --build -d
sleep 3
curl -s http://localhost:8000/health
```

The expected output is:

```
{"status":"ok"}
```

This endpoint belongs to the HTTP interface that all three hosting tiers in the notebook (Docker, Modal and Kubernetes) share, so Tomasz can reuse the same `/health` path when the agent moves to another host.